The `oncall-handoff` report template in Anthropic's claude-tag-oncall plugin handles a monitor that fired repeatedly with nothing actionable by placing a proposal in the verdict column of the alerts table, not in a section of its own. The proposal is to tune the monitor to a stated value, re-route it, convert it to a ticket, or delete it. Each proposal is labeled by kind: coverage (a human noticed something no rule watched), late (the rule fired long after onset), or noise (fired repeatedly, ignored). The postmortem skill uses the same taxonomy for detection gaps.